**Setting up a Ruby project for Claude Managed Agents**

Claude Managed Agents can be driven from Ruby through Anthropic's Ruby SDK, which ships as the `anthropic` gem.

**Step 1: Install the gem.**

```bash
gem install anthropic
```

**Step 2: Load it and build a client.**

```ruby
require "anthropic"

client = Anthropic::Client.new
```

Called with no arguments, the constructor finds credentials in the environment. It can use `ANTHROPIC_API_KEY`, `ANTHROPIC_AUTH_TOKEN`, or a profile created by signing in with `ant auth login`, a command of the `ant` CLI. For local development, prefer this form and keep keys out of your code.

**Step 3: Pass a key only if you have to.** When one specific key must be injected, the constructor accepts it as `api_key:`.

```ruby
client = Anthropic::Client.new(api_key: "your-api-key")
```

**Step 4: Know the limit of a CLI sign-in.** If your credentials come from `ant auth login`, check your gem version. Through at least version 2.22.0 of the gem, the client never renews that sign-in, so your program cannot count on the client to refresh it.

**Step 5: Learn two method and parameter names.** Ruby's `Kernel` module already defines `system` and `send`. To avoid shadowing `Kernel#system` and `Kernel#send`, the SDK adds a trailing underscore and uses `system_:` and `send_(`. Write those forms everywhere in Managed Agents code, including when you give an agent its system prompt.